# Code review: a shell setup for Claude Code mod images

A teammate runs Claude Code in a tmux pane inside Ghostty. A mod's `Image` element shows only its dimmed `alt` text, and the teammate proposes this setup:

```bash
export CLAUDE_CODE_FORCE_TERMINAL_IMAGES=1
tmux set -g focus-events on
```

**Line 1: remove it.** Setting `CLAUDE_CODE_FORCE_TERMINAL_IMAGES` to `1` is for users who see the dimmed text in a terminal that draws kitty graphics protocol images with Unicode placeholders. It shouldn't be set when tmux's `allow-passthrough` is off, which is the state of this machine. The same warning covers GNU screen, tmux older than 3.3, and tmux popups. In all four situations the result is worse than before: no picture appears, and a box takes the place of the `alt` text.

**Line 2: correct but incomplete.** Drawing an `Image` inside tmux depends on two options, `focus-events` and `allow-passthrough`, and both have to be `on`. Ghostty and kitty also accept `all` for `allow-passthrough`.

**Suggested replacement:**

```bash
tmux set -g allow-passthrough on
tmux set -g focus-events on
```

**Follow-up steps to add to the setup notes.** After running the commands, detach from tmux, reattach, and restart Claude Code. Attaching tmux later from a different terminal calls for another restart of Claude Code. Both lines also belong in `~/.tmux.conf`, which keeps the options in place when the tmux server restarts.

**Before merging.** Confirm that the machine has Claude Code v2.1.310 or later and tmux 3.3 or later, since the options are only part of what tmux needs.